Tomás built a small watcher process that waits for each new agent session to appear and then sends it the opening instructions. The watcher is one more thing to keep alive, and he would like to delete it.

Create Deployment (`POST /v1/deployments`), part of the Claude API's beta Managed Agents, covers this with `initial_events`. The array holds the events sent to each session immediately after the session is created. It needs at least 1 event and allows at most 50. Each event has one of three types: `user.message` sends a user message, `user.define_outcome` defines an outcome for the agent to work toward, and `system.message` appends privileged context.

```json
{
  "initial_events": [
    {
      "type": "user.message",
      "content": [{"type": "text", "text": "Summarize the open bug reports."}]
    }
  ]
}
```

An empty array falls below the minimum of one event.